Push notifications in a personal budgeting app are written by Claude Haiku 5.5. The prompt says "use exactly 30 words," and the developer added a script that counts words and resends the request when the total is off, which makes users wait longer.

A different instruction works better. Asking Claude directly to be concise, or to reduce its verbosity when output runs long, shortens responses, and shorter responses lower latency on the Claude API. For a specific limit, a count of paragraphs or sentences is more effective than an exact word count or a word limit, because LLMs count tokens instead of words.

The prompt could read:

```text
Be concise. In 2 sentences, tell the user how this week's spending compares with last week's: [spending data]
```

The length target is now one that doesn't depend on counting words.